**Running, waiting and finished: three situations in an outcome session**

An outcome in Claude Managed Agents (beta) is a loop in which an agent produces an artifact, a grader scores it against a rubric, and the agent revises. A client has to tell apart three situations, since the same event is treated differently in each.

While the loop is running, the client has little to do. The agent continues on its own until a terminal result, and reminders to keep going should not be sent. A `user.message` may be used to nudge direction. A `user.interrupt` pauses the outcome, records `result: "interrupted"` and leaves the session `idle`, ready for a new outcome or a conversational turn.

A waiting session is stricter. At `stop_reason: requires_action` it is waiting on the client, and at `budget_reached` it is paused at its budget. Either way only settle events are accepted, and a steering `user.message` or a chained `user.define_outcome` is rejected with a 400. Async tools relax one case: the steering message is usually accepted at `requires_action`. An interrupt at the budget pause raises no such error. It is accepted and ignored, and the outcome remains active.

Recognizing a finished session is the job of the drain loop, the loop that reads events until there is nothing left to wait for. Its exit test is the same with or without outcomes. In TypeScript:

```typescript
if (event.type === 'session.status_idle' && event.stop_reason?.type !== 'requires_action') break;
```

The second half keeps the loop alive when the session is waiting on the client. A grader event cannot stand in for this test: `span.outcome_evaluation_end` with `needs_revision` marks the end of one grading pass, after which the session keeps running.